You have thousands of established customers and want a Claude API user profile for each of them. The total isn't a problem, since an organization may hold any number. Speed is: creation is rate limited, which makes a conversation with your Anthropic account team the first step, because they can lift the limit for the bulk job. Exceeding the limit gets you a `429` error carrying a `retry-after` header.